Server memory and session size are the two kinds of limits to repeat in the old files when rolling back self-hosted Claude Managed Agents. Set the server's current memory limit in `server.resources.limits.memory` on Kubernetes, or on the server's service in the old `docker-compose.yml` on Docker Compose. Copy `limits.max_event_read_bytes` and `limits.max_model_request_bytes` if you raised them, unless the target is 0.16.x or earlier, which doesn't start with either. A session that has outgrown the old limits ends permanently at its next turn.